When a pitch deck derives an implied valuation for a company from other deals, it lists each deal's date, target, acquirer and value, shows the EV/Revenue and EV/EBITDA multiples, and summarizes the multiples with their mean, median, high and low. The subject company's own metrics are also needed for the implied valuation. This slide type is the transaction comparables slide, described in `slide-templates.md` within the Pitch Agent plugin's pitch-deck skill in the anthropics/financial-services GitHub repository.